# Before and after: five behaviors changed in Claude Code 2.1.352

**Artifact size.** The Artifact tool, which publishes pages and files, previously accepted up to 23 MiB. From Claude Code 2.1.352 the limit is 32 MiB.

**MCP event subscriptions.** In Remote Control, VS Code and Claude Desktop sessions, a subscription to events from an MCP server used to end after 30 minutes. It no longer ends at that point in those sessions.

**Fullscreen scrolling.** Scroll acceleration in fullscreen is now off by default in three terminals: Terminal.app, Ghostty and Rex. Setting `wheelScrollAccelerationEnabled` to `true` turns it on again.

**Scheduled tasks on the web.** The change applies to a scheduled task in Claude Code on the web whose model the organization has turned off. The changelog's example is a Sonnet task: it used to switch to Opus, and it now usually runs on the newest Sonnet that the organization allows.

**Code review output.** The `/code-review` command now looks for missed bugs and hides minor findings, under three conditions:

- It runs in `claude -p` or in VS Code.
- The model is Opus 5.5 or Fable.
- Effort is below max.

Either of two flags shows the hidden findings:

```
/code-review --include-nits
/code-review --include-pre-existing
```